A missing plugin config, or one with `[PLACEHOLDER]` values still in it, means that setup of the corporate-legal plugin in Anthropic's claude-for-legal repository has not been run. In either case Claude is told to send the user to `/corporate-legal:cold-start-interview`, the first-run interview that writes the practice profile. The reason given is that customization is for adjusting a profile the user already has. This check belongs to the first step of the `/corporate-legal:customize` skill.